**Code review: a Python tool that reports "still running"**

The change below adds a slow export tool to a script built on the tool runner, the beta helper in Anthropic's Python SDK that runs Claude's tool calls automatically. `start_export` is the author's own function.

```python
@beta_tool
def export_report(name: str) -> str:
    """Export a report by name."""
    start_export(name)
    return "still running"

client = anthropic.Anthropic()
runner = client.beta.messages.tool_runner(
    model="claude-opus-5-6",
    max_tokens=1024,
    tools=[export_report],
    messages=[{"role": "user", "content": "Export the March report."}],
)
final_message = runner.until_done()
for block in final_message.content:
    if block.type == "text":
        print(block.text)
```

**What is fine.** The script needs no intermediate messages, so `runner.until_done()` is the right call. It returns the final message, and the loop prints the text blocks in `final_message.content`.

**What must change.** The author is imitating async tools, the Messages API feature in which Claude carries on with other work while a slow tool finishes. The tool runner has no support for it. A tool function in the runner has no way to return a result that marks the tool as still running, and the string above simply becomes a single text content block. The feature's wait tool is also unavailable: if Claude calls it, the runner replies with its unknown-tool error, such as `Error: Tool 'wait' not found`.

**Two ways forward.** The first is to have `export_report` finish the export and return the real outcome, which suits the runner because Claude waits for every tool result. The second is to drop the runner and write the loop by hand, which is required for async tools.